The beta value `efs-2026-10-01` must be passed explicitly by SDK code that attaches or detaches customer-owned storage, meaning a bucket in your own cloud account that holds a workspace's Sealed Safety Data under Enterprise Frontier Safeguards (beta). The rule is the same in Anthropic's Python, TypeScript, C#, Go, Java, PHP, Ruby and Rust SDKs. Attach and detach are workspace requests that set `inference_data_privacy`, and on those the SDK omits the `anthropic-beta` header, though it sends it on External Storage requests (calls on Anthropic's record of your bucket).